**Keeping the same credit when a refused turn changes models**

An application already retries refusals on a second model and relies on fallback credit. Its developer then enables Resumable Messages, a Claude API beta, and `claude-opus-5-5` refuses after producing several sections of a long document. The credit for the retry is unchanged, but it now comes through a different token. Another model might be able to pick up the turn, and what the application sends for that is the resumption token, which replaces the fallback credit token on these requests.